**Presenting the pK-12 AI Fluency workshop offline**

Running the workshop offline, or printing handouts for it, calls for a saved copy of the materials. Both the deck and the facilitator guide from Claude Academy's AI Fluency for pK-12 Train the Trainer kit can be kept as a PDF or as an HTML file. The facilitator gets these files by opening the "Deck and facilitator guide" lesson and using its Download menu.